Birdwatchers ask a field-guide assistant what has been spotted nearby, and a sightings tool fetches the answer. Two things bother the Python developer. The tool sometimes returns an error, and the agent carries on regardless. When it succeeds, the output is a long regional list that he wants to tidy and cache.

Both jobs fit the Claude SDK tool runner (beta), the helper that executes tools and sends their results to Claude in a loop. It lets code act on a tool result before Claude receives it.

Calling `generate_tool_call_response()` (or its counterpart `generateToolResponse()`) exposes the result for inspection. On an error, he can stop early or handle it himself. On success, he can mutate the result before it goes back: transform the output into a shorter form, or add `cache_control` for prompt caching. Neither change requires a manual loop.